An operator at a used-book marketplace shut everything down first, reasoning that a stopped system is safer to copy from, and now wants to move the appraisal agent's data to a new server version.

The Docker Compose upgrade of self-hosted Claude Managed Agents to 0.20.0 expects the old stack to be running at this step. From its Compose directory, the one holding `docker-compose.yml`, run:

```bash
releases="<directory>"
tar -xzf "$releases/<archive>.tar.gz" -C "$releases" &&
sh "$releases/<archive>/compose/keep-names.sh" && cp .env compose.config.yaml "$releases/<archive>/compose/"
```

Here `<directory>` is the full path of the permanent directory holding the archive, and `<archive>` is its file name without `.tar.gz`. The `keep-names.sh` script writes the current database and volume names into `.env`, and the `cp` then carries that file over, which lets the new stack find the data. If any command fails, resolve the error before editing the new files.